**Getting a skill into scheduled or Bedrock sessions**

A cloud scheduled task run on a self-hosted runner lacks its owner's skills, and no skills are downloaded for sessions whose model requests go to Bedrock or Agent Platform. Give these sessions a skill by building it into the runner image, or by committing it under the repository's `.claude/skills/` when the session isn't a project thread. What they miss is the download Claude Code performs when someone starts their own session: the skills enabled on that person's claude.ai account, placed in the session's config directory. Self-hosted environments are a Team and Enterprise public beta.